**Reading and resending the environment of a level on a restricted pool**

An update that repeats a Slack channel's own stored environment leaves that environment untouched in the beta Claude Tag API for Claude Enterprise organizations, even when it's a restricted pool, a self-hosted runner pool limited to some members. Workspaces follow the same rule. Reads don't hide such a pool, and the API also accepts assigning a channel or workspace to a pool open to all members. In each case the value involved is the pool's `ccpool_` ID, held in `environment_id`.